A shell one-liner at a bike-sharing operator printed ten colleagues from the company's Anthropic organization. When a developer moved it into Python, keeping the same number, the output ran to every member.

Nothing is broken; the number means different things in the two tools. Both call Claude Platform's Admin API, which manages organization members. On the `ant` CLI, `--limit 10` in `ant beta:organization:users list` caps the results. In the Python SDK (releases from August 26, 2026 on), `limit=10` is the page size, and the iterator keeps requesting more pages. To match the old behavior, stop the loop yourself:

```python
for count, user in enumerate(client.beta.organization.users.list(limit=10), start=1):
    print(f"{user.id}: {user.email} ({user.role})")
    if count == 10:
        break
```

Remove the `break` when the whole membership is wanted.